A salesperson on an equities desk has two minutes per client call and needs only the few items that will decide how a stock trades after results. The fourth step of the `earnings-preview` skill, in Anthropic's anthropics/financial-services repository, produces that short list. It is called the Catalyst Checklist, and it has Claude identify the 3-5 things that will determine the stock's reaction. The skill gives this template:

```
1. [Metric] vs. [consensus/whisper number] — why it matters
2. [Guidance item] — what the buy-side expects to hear
3. [Narrative shift] — any strategic changes, M&A, restructuring
```

The first line compares a metric with published consensus or with the whisper number, an expectation drawn from buy-side surveys. The second concerns forward guidance, and the third covers changes in the company's story. The checklist appears in the final one-page preview.